Before connecting Claude to Google Workspace for single sign-on (SSO), an organization should check who holds which permissions. Access on the Google side has to be at the Super Admin level. What Claude asks for depends on the type of organization: Team and Enterprise plans call for an Owner or Primary Owner, and Console organizations call for an Admin. Domain verification in Claude's organization settings comes first as well. Together these make up the prerequisites for Google Workspace SSO setup.